A puzzle magazine prints spot-the-difference pages, and its developer checks them by requesting a description of each picture separately and comparing the texts. Claude can take both pictures in one request and analyzes them jointly, which suits comparisons, questions about differences, and sequences such as pages of a document.

The pattern is a single `user` message: a label, an image, a second label, a second image, and the question last. With the Python SDK and Claude Opus 5.6:

```python
client = anthropic.Anthropic()
message = client.messages.create(
    model="claude-opus-5-6",
    max_tokens=1024,
    messages=[{
        "role": "user",
        "content": [
            {"type": "text", "text": "Image 1:"},
            {"type": "image", "source": {"type": "base64", "media_type": "image/png", "data": image1_data}},
            {"type": "text", "text": "Image 2:"},
            {"type": "image", "source": {"type": "base64", "media_type": "image/png", "data": image2_data}},
            {"type": "text", "text": "How are these images different?"},
        ],
    }],
)
```

Here `image1_data` and `image2_data` hold the base64-encoded PNG files.